**Where do I swap the icon and description on my connector?**

*We rebranded. New logo, new copy, and one of our categories no longer fits. The connector is live in the Claude directory. Who do I contact?*

You can handle this yourself in the developer portal at claude.ai/directory/manage. For a connector listed in the Claude directory, the description, categories, icon, and other listing details are all edited there. Not every edit behaves the same way: some changes can be made directly, while others require review. Tool names shown on the listing, for example, are updated through a listing edit that a reviewer approves. A rebrand can't change the URL slug, which is fixed after publication.